**I noticed a typo in turn 3 while my compaction job was running. Fix it now?**

*Chatty question, sorry. The summary call is still pending and I'd love to tidy up an old message before continuing.*

Leave turn 3 alone. With on-demand compaction on the Claude API (beta `compact-2026-09-04`), the server summarizes the messages of an earlier request into a signed `compaction` block, and while it works, nothing you have already sent may be edited. The conversation itself can carry on: send the next turns against the full, uncompacted history, appending new messages as usual. If the typo matters, put the correction in a new user message. The shortened history only comes into use after the block arrives, on the first request that carries it.